Three versions of the same file are circulating among Greg's executives, and the chief revenue officer just quoted figures from last Tuesday's copy. Greg, a sales operations lead, also gets constant requests to re-sort the table for one region head or another.

A spreadsheet is only a snapshot. Greg can instead ask Claude Cowork to publish his renewal-risk table as an artifact, a published version that leadership opens from one link, with filters such as segment, owner, and risk. After running the renewal risk audit in Cowork, he writes:

```
Publish that renewal-risk table as an artifact for sales leadership, filterable by segment and owner.
```

Leaders open that link and filter the table themselves. A scheduled Cowork task can also refresh the artifact when it reruns the audit.